# Design note: building an eval that compares Claude models on field extraction

**Purpose.** An eval is a collection of cases run on each Claude model under consideration, with every run scored on how many cases came out right. This note uses Claude Academy's fictional Meridian consultancy, whose prompt extracts a project ID, a schedule status, and a top risk from project reports.

**Cases.** Each case holds one input the prompt will see and the answer expected for it. The expected answers are written by a person working from the input, and they exist before any model has run.

**One variable.** All models receive identical cases and an identical prompt. The model is then the only thing that changes between runs.

**Mix of inputs.** Meridian's 50 cases are one month's reports, of three kinds:

- 30 typical reports
- 10 reports that cover several projects at once
- 10 reports with no risk section

Scores are broken down by kind as well as given overall. In the August 2026 run, Claude Haiku 4.5 reached 90% on typical reports and 100% on multi-project reports, but only 50% on reports missing a risk section. An overall figure alone would not have shown where its errors clustered.

**Grading.** A script compares each field with the expected answer, and the strictness depends on the field. The project ID and the schedule status have to match exactly. The top risk is a sentence, so the script compares it more loosely and accepts slight changes in wording.

**Unit of success.** One case is one task, which here means one report. The task counts as completed only if all three fields are right, so two correct fields out of three is a miss.